**Worked example: refusals after a customer relinks**

A scheduling product bills a customer's Claude organization through linked billing (Claude Platform OAuth, beta), sending requests to `/v1/chat/completions` with the customer's access token. The connection between the organization and the product's user profile ends, and the customer links again. Requests now fail with `403`, although the connection status reads `connected`.

The engineer pulls the logged `error.message` and request ID for each failure. Every request was refused before Claude began replying, so nobody was billed.

One candidate is `user_profile_billing_not_authorized`: no connection lets the request bill the profile it names, and the response doesn't explain why. Its first check is the request itself. It must name the profile the customer linked and authenticate as the operator service account of the app they linked through, or with that connection's access token. A mistake here is fixed in the request; linking again wouldn't help. The profile is correct.

Timing comes next. A new connection can take about 10 seconds after the code exchange, which justifies waiting that long and sending once more. This exchange was an hour ago, and outside those first seconds a `402` or `403` repeats for as long as its cause lasts.

The stored token turns out to be from the earlier connection. An access token works only for the connection that issued it; once that connection ends, the token can draw this `403` or a 401 `authentication_error`, even after relinking. Such a `401` would have had the `/v1/messages` error form and the `request-id` header, on either endpoint.

Switching to the new connection's token resolves it. Had neither explanation applied, a refused request's ID would go to Anthropic support or the account team.